`commonroom_enroll_in_sequence` and `commonroom_push_contacts` are the two tools that the Common Room plugin's contact-actions skill names for starting a run, meaning one action applied to an audience of contacts. The skill, found in Anthropic's knowledge-work-plugins repository, has Claude call one of them only after the seller approves. Claude is then to report the runId that identifies the run and any contacts rejected up front. The skill adds: "Never chain a second run without asking."